Shift rosters for a bakery chain are streamed from Claude as JSON, and roughly once a day the job dies midway with a read timeout. The HTTP client closes any connection that stays silent for 20 seconds.

That limit is too tight for streaming structured outputs on the Claude API, whether JSON outputs (`output_config.format`) or strict tool inputs (`strict: true`). During a long pause the API sends `ping` events, and the gap between them can reach 30 seconds. Set the client's idle timeout higher than 30 seconds so a quiet but healthy stream survives.

A second check belongs at the end of the stream. Read the stop reason in the `message_delta` event before saving the roster, because a refusal or the token limit can end a response early and leave the JSON unfinished.